**My blank agent on self-hosted Claude Managed Agents hangs on its first `bash` call. What am I missing?**

Most likely a worker. On a self-hosted Claude Managed Agents server, a blank agent's built-in tools, such as `bash`, run on a worker that polls an environment. With no worker, the first tool call waits until one runs it, which fits what you describe.

When you start a session, select an environment that a worker is polling. If you can't tell which environments have one, ask an administrator, who can see an environment's workers on its **Workers** tab in the server's browser console.